A marketing coordinator is writing a cheat sheet for colleagues who are new to working with Zoom through Claude. She needs sample sentences that show what people can ask for.

The "Search and Act" guide in the zoom-mcp skill, part of the partner-built Zoom plugin in Anthropic's knowledge-work-plugins repository, supplies four example prompts. Three of them involve searching for meetings and acting on the results:

- "Find meetings about the product launch in February and summarize them."
- "Look up last week's all-hands and pull the recording resources."
- "Search for Q1 planning discussions and create a Zoom Doc from the recap."

The fourth, "I need to reschedule a meeting", is treated differently and is handed off to the REST API skill. The guide routes deterministic operations like rescheduling there instead of assuming the current Zoom MCP tools can create, update or delete meetings.